The TypeScript Agent SDK's version number tracks the version of the Claude Code binary bundled with it. SDK v0.3.191, for example, bundles Claude Code v2.1.191, and the two share the patch number 191. When a feature of the SDK requires a particular Claude Code version, it needs the release of `@anthropic-ai/claude-agent-sdk` with that same patch number or a later one.